A candle manufacturer's order-summary service runs on the Claude API, and the accountant is leaving the finance side to help with sales. The admin tries two edits in one workspace, the subdivision of a Claude Platform organization that holds this service. Removing the accountant doesn't work, and neither does handing the accountant's Workspace Billing role to a replacement.

Both results come from one rule. Workspace Billing is inherited from the organization `billing` role. Billing members receive it automatically, and nobody can assign it by hand. While the accountant holds the `billing` role, they can't be removed from a workspace, and their workspace role can change in only one way: an upgrade to Workspace Admin.

The fix happens at the organization level. Give the replacement the organization `billing` role, which brings Workspace Billing with it, and change the accountant's organization role before editing their workspace access.